**What does an MCP log message look like on the wire?**

A Model Context Protocol (MCP) server sends each log message as a JSON-RPC notification with the method `notifications/message`. Its params are `level` (the severity), `logger` (an optional logger name) and `data` (arbitrary JSON-serializable content). Here is a database connection failure:

```json
{
  "jsonrpc": "2.0",
  "method": "notifications/message",
  "params": {
    "level": "error",
    "logger": "database",
    "data": {
      "error": "Connection failed",
      "details": {
        "host": "localhost",
        "port": 5432
      }
    }
  }
}
```

In protocol version `2026-07-28`, such a notification is allowed only for a request whose `_meta` includes `io.modelcontextprotocol/logLevel`. Logging is deprecated as of that version, and new implementations SHOULD NOT adopt it.